**What the `is still starting` error means in Claude Code**

If Claude's LSP tool calls come back right away with an `is still starting` error, a plugin's language server has needed more time to start than its `requestTimeout` allows (`60000` milliseconds unless configured). The error lasts only until the server becomes ready. Before that limit is reached, requests simply wait. Claude Code behaves this way when the server's entry in `.lsp.json` or `lspServers` has no `startupTimeout` value; an entry that sets `startupTimeout` fails the waiting request and stops the server instead.